In a Claude Messages API 429 response, `enforced_spend_limit_reached` is the value of `error.details.error_code` that signals the monthly spend cap. It means the usage tier's cap on spending for the month has been hit, which is a different cause from exceeding a per-minute limit on requests or tokens. Such a response has no `retry-after` header, and retries fail until access resumes.